**Scoring an API for use by AI agents**

Can an AI agent discover a given API, call it, and recover when it hits an error? A team that wants to assess this, or to improve it, can start from a Postman collection or OpenAPI spec it already has and get that artifact scored. In the Postman plugin, listed in the Claude plugin marketplace on claude.com, the component described for this purpose is called `ai-readiness`.